Giving calling plans to a Zoom Room in Zoom Phone takes a POST to the room's `calling_plans` path, and taking one plan away takes a DELETE with `{type}` appended to that path.

```
POST   https://api.zoom.us/v2/phone/rooms/{roomId}/calling_plans
DELETE https://api.zoom.us/v2/phone/rooms/{roomId}/calling_plans/{type}
```

The Zoom plugin for Claude, in the anthropics/knowledge-work-plugins repository, lists these in its Zoom Phone API inventory. Assignment has the operation ID `assignCallingPlanToRoom`, and removal has the operation ID `unassignCallingPlanFromRoom`.